**Q: We've run OAuth for years. Why would a URL as client ID beat pre-registration or DCR when an MCP client and server are strangers?**

SEP-991, a Model Context Protocol (MCP) proposal created 2025-07-07 and now Final (a historical record; the current specification is authoritative), calls this the "no pre-existing relationship" problem. Pre-registration requires coordination, and Dynamic Client Registration (DCR) makes servers manage a registration database. It argues that Client ID Metadata Documents, JSON descriptions hosted at the client's HTTPS URL, offer four advantages:

- The URL is both identifier and trust anchor.
- Clients publish metadata and servers consume it without coordination.
- Servers set their own trust criteria without requiring client changes.
- URLs are stable and auditable, unlike DCR's ephemeral IDs.

Where a relationship already exists, pre-registration remains optimal.